API support for Claude's multilingual capability is listed as "Always on" for the two APIs that offer it: the Messages API and Managed Agents. Multilingual support refers to Claude reading and writing languages beyond English. Since it is always on, neither API needs it to be enabled first. What remains for the developer is steering: Claude infers the response language from the conversation, and production applications should state the target language explicitly, most reliably in the system prompt.